Curriculum director Olu was assembling a binder for an in-service day and adding a credits line under each outside resource. For the AI workshop materials from Claude Academy, he had left two blanks: who holds the copyright, and what license applies.

Both answers are stated for the AI Fluency for pK-12 Train the Trainer course. The materials are copyright 2026 Anthropic and the American Federation of Teachers, and they are released under the CC BY-NC-SA 4.0 license. Olu's credits line can read: "AI Fluency for pK-12 Train the Trainer. Copyright 2026 Anthropic and the American Federation of Teachers. Released under the CC BY-NC-SA 4.0 license." It names both copyright holders and gives the license with its version number, 4.0.